Workload Identity Federation is the authentication route meant for `ant` CLI workloads on Claude Platform that run without user interaction, namely CI, servers and containers. It takes the place of `ant auth login` in those environments, because that browser-based OAuth sign-in is intended for local development and scripting on a developer's own machine. Federation is one of the credential sources that `ant auth status` can report as selected.